**Q: I'm building a switch statement for failed bash code execution results in the Claude Messages API. Which error codes do I have to cover?**

There are five. The Claude Messages API collects them in the type `BashCodeExecutionToolResultErrorCode`, whose value is one of these strings:

- `"invalid_tool_input"`
- `"unavailable"`
- `"too_many_requests"`
- `"execution_time_exceeded"`
- `"output_file_too_large"`

The type's summary line in the API reference names only the first three and then says "or 2 more". The two that it abbreviates are `"execution_time_exceeded"` and `"output_file_too_large"`, so a switch built from the summary line alone would miss them.